Homeowners using a renovation-quote app often remember something ("add a skylight") while a plumber's estimate is still pending. The developer stores those notes in a queue and delivers them only after the estimate tool has its answer.

A Claude Managed Agents session created with `async_tools={"type": "enabled"}` makes the queue unnecessary. It accepts a `user.message` at `requires_action`, and a `system.message` can follow in the same request. In Python:

```python
client.beta.sessions.events.send(session.id, events=[{
    "type": "user.message",
    "content": [{"type": "text", "text": "Add a skylight."}],
}])
```

Except after some stops, the message doesn't answer or cancel the open call, so the estimate still needs its result.

Keep handling 400 errors. Some requests at `requires_action` still get one, such as a `user.define_outcome`, or a `user.message` with a `user.interrupt` in the same request. A `user.message` at the session's budget also gets a 400.